After one try at getting a usable poetry worksheet from an AI tool, a ninth grade English teacher concluded that he is bad at prompting. The draft was too easy and the questions missed his focus on imagery.

A weak first draft is expected, according to Claude Academy's "AI Fluency for K-12 Educators" course. Its Description-Discernment loop, a cycle of describing what is wanted and judging what the model returns, is iterative. A first prompt rarely gets the result right, so the person refines it using what each response teaches them.

His disappointing worksheet taught him two things: the AI did not know the level of his students, and it did not know that imagery was the target. His second prompt states both. Whatever the second response reveals then shapes a third prompt, if one is needed.